# Timeline of a stop in openshell-policy

The openshell-policy reference (`managed-agents/self-hosted-sandboxes/openshell-policy` in anthropics/claude-quickstarts) runs the tools of Claude Managed Agents sessions in NVIDIA OpenShell sandboxes. Running `agentpolicy stop` sets off this sequence.

**First, the record.** A stop is an entry in the ledger, the file where decisions are logged. Its scope is one session, every session of an agent, of an environment or of a profile (a kind of agent), or all sessions. From the moment it is written, the dispatcher refuses the covered sessions by running `agentpolicy stopped` before it creates, reuses or restarts any sandbox. `grow`, which decides proposals for more access, decides nothing for them.

**Second, the network.** Each covered running sandbox has its network rules replaced with none through `UpdateConfig`, which hot-reloads. In testing, the supervisor picked up the empty policy about eight seconds later.

**Third, the sandbox.** `StopSandbox` ends the worker and its tools. A sandbox in Error is deleted instead. The agent runs as the same user as the sandbox's main process and can kill it, which causes the Error state, and OpenShell 0.1.2 then reports success for `StopSandbox` while whatever the agent started keeps running.

**Fourth, the session.** With the operator's API credential, the session is sent `user.interrupt`. This comes last because an interrupt alone is not a stop.

**Afterwards.** Every step leaves a `halt` entry. A step that fails does not block the others and is never retried. The stop stands regardless, even when no gateway can be reached, and the command exits non-zero and names the failed steps. On a full disk, where the ledger cannot be written, the steps still run, but the command says the stop is not recorded: the dispatcher would serve those sessions again.